Off-by-one bugs are a risk when one function resolves every kind of location in Claude's cited answers. The first character of a plain text document is position 0, the first block of a custom content document is block 0, and the first document in the request is document 0. The first page of a PDF, however, is page 1. In the Claude API's citations feature, page number ranges are 1-indexed and the character, content block and document indices are 0-indexed.